A Rust developer who needs streaming, structured outputs, retries or pagination when working with Claude can get all four from one Anthropic library. The same library supports tracing, which it does with OpenTelemetry, and both its requests and its responses are typed. It is the Rust SDK for the Claude API, a software development kit that entered public beta on December 16, 2026.